**Interview drill: securing URL inputs for Claude's web fetch tool**

These prompts test knowledge of how the web fetch tool in the Claude Messages API validates URLs. A model answer follows each.

**"Claude can't fetch a URL that only it wrote. Is there a gap?"**
With default settings, yes. A client-side tool result is an accepted source even when it repeats Claude's text. Output from code that Claude wrote, a command printing its input, and an error message quoting that input all qualify. The optional `url_sources` parameter can stop such results from counting.

**"Describe that parameter."**
It has one key per allowed source, and each defaults to `{"type": "all"}`. `user_input` takes just `"all"` or `"none"`. `client_tool_results` and `server_tool_results` take those two values or an `"only"` or `"except"` filter naming tools. All four of `web_fetch_20250910`, `web_fetch_20260209`, `web_fetch_20260309` and `web_fetch_20260318` support it.

**"What is wrong with this key?"**

```json
{
  "server_tool_results": {
    "type": "only",
    "tools": [{ "type": "tool_reference", "name": "run_code" }]
  }
}
```

`run_code` is a client tool, and this key's filters must name a server tool, `web_search` or `web_fetch`, that is present in the request's `tools` array. Client tools belong under `client_tool_results`. A name without a proper match makes the request fail with an error.

**"A client tool returns a URL containing a password. Will it be fetched?"**
Not if the password appears only in that tool result; the fetch ends in `url_not_allowed`. A credential counts as provided when it is in the system prompt or in the text of a user message. The system prompt still cannot make a URL eligible by itself. Including the URL in a user message makes it fetchable.